The new containers started without errors, so an engineer at a bike-share operator is ready to shut off the old deployment that connects Claude to the docking-station status server. All she has checked so far is that everything looks healthy.

A healthy-looking stack is the wrong signal for an MCP tunnel in Claude Enterprise. The proxy can't detect a server certificate that the tunnel doesn't trust, so the tunnel stack can look healthy while each request fails.

During a certificate option change, the gate is the tool call test on the setup page, Helm or Docker Compose. She continues only when the second install, the one with the new option, passes that test. After it passes, she moves any added Docker Compose hosts to the second install, and then removes the first install using its own name and directory.